**Q: Zoom Meeting SDK Linux: do method arguments stay fixed across versions? If not, what's the defense?**

They do not always stay fixed. In its table of common breaking changes, the partner-built Zoom plugin's Meeting SDK Linux guide (in anthropics/knowledge-work-plugins) includes method signature changes, meaning changes to the parameters that a method takes. The example it gives is `subscribe(user_id)` becoming `subscribe(user_id, type)`. The two-argument form appears in the guide's video recording pattern:

```cpp
video_renderer->subscribe(user_id, RAW_DATA_TYPE_VIDEO);
```

The mitigation listed for signature changes is to check return codes. When the SDK updates, the same guide also says to check the header files for the actual method signatures.